**My teammate says app settings in a plugin are harmless config and only hooks that run code get flagged. True?**

Your teammate is wrong on both points. In the Claude Enterprise Plugins API, `reach` describes how far a plugin version extends on members' machines and beyond. A version that isn't `remote` becomes `privileged` if it declares settings that the plugin applies to the member's app. It also becomes `privileged` if it declares a hook, and the hook's type is irrelevant: one that merely posts to a URL qualifies.

Location explains why this matters. A privileged item runs or takes effect wherever the member's session runs, and that may be the member's own computer. Some items can send data elsewhere from there, the URL-posting hook being one case.